**We run Claude through Amazon Bedrock. Can I follow the standard Claude Managed Agents migration steps as they are?**

Not entirely. Claude Managed Agents is available on Amazon Bedrock in beta, but parts of the general migration steps don't apply there as written. Read the Claude Managed Agents for Amazon Bedrock guide first, before you change any code.

Bedrock is one of four platforms that offer the feature, and it is in beta on every one of them:

- Claude API
- Amazon Bedrock
- Claude Platform on AWS
- Claude Models on Google Cloud (Anthropic managed)

Amazon Bedrock and Claude Platform on AWS are separate entries on that list, and the warning names Bedrock.